**Claude Approvals and direct pushes**

Claude Approvals posts its check on the GitHub pull requests that it evaluates, reporting who has to approve them under the repository's policy file. A push made directly to the default branch gets no check at all. The safeguard is a GitHub setting: require pull requests on the default branch, so that changes can't arrive there by a direct push.